**Where to look for help when running Claude on a Team or Enterprise plan**

An administrator who has to set up a workspace, add seats, or manage Claude for a whole organization should open the Claude Help Center (support.claude.com) and go to the collection called "Team and Enterprise plans". Those three jobs are exactly what that collection of help articles says it covers.

Inside, the articles are sorted into seven sub-collections, each named for a topic. Matching the question to a name is a reasonable way to pick the first one to open:

- **What are these plans?** Begin with *Plan overviews*.
- **What do I do first?** Try *Get started*.
- **Is the question about charges?** Open *Billing*.
- **Is it an administrative task?** Look in *Admin management*.
- **How is the organization using Claude?** Check *Analytics and usage*.
- **What can Claude do on these plans?** See *Capabilities*.
- **Does it concern security or compliance?** Go to *Security and compliance*.

Consider a person who has just been asked to bring Claude to a company and knows little about either plan. Going by the names, that person could read Plan overviews first, continue to Get started, and turn to Admin management when administrative questions arise.

Some questions touch more than one name. Adding seats, for example, is within the scope of "Team and Enterprise plans", but no sub-collection is titled "Seats". In that case, check the sub-collections whose names come closest, such as Admin management and Billing, all of which sit inside the same parent collection.